A developer who gives Claude tools may also want to write the opening of Claude's reply in advance. The Claude API gained support for that combination on January 15, 2025. The technique of providing the start of the response is called prefilling, and the update on that date made it usable alongside tools.